An analyst's notes on a medical device maker mix next year's product launch with an overseas push that may take four years. Her director says readers cannot tell what comes soon and what comes later.

The Growth Outlook (pages 20-22) in the report template of Anthropic's initiating-coverage skill, in the anthropics/financial-services repository, separates short-term growth drivers (1-2 years) from medium-term growth drivers (3-5 years). The launch belongs in the first list and the overseas push in the second.

Each major driver is then analyzed under four headings. Current State gives baseline metrics and current performance. Opportunity covers market size, company positioning and growth potential. Timeline & Milestones states the expected near-term and medium-term progress. Risks & Challenges describes what could prevent the opportunity from being realized. She repeats the four headings for every major driver.